**`thinking: {"type": "between_tools"}` and effort changes on Claude Sonnet 5.5**

`thinking: {"type": "between_tools"}` can't be paired with per-message effort on Claude Sonnet 5.5. Per-message effort is the Claude API beta in which a `system` message sets a new effort level, and a request holding both gets a 400 stating that effort cannot change when thinking is disabled. Effort is free to vary if the `thinking` field is left out or is set as follows:

```json
{"thinking": {"type": "adaptive"}}
```